A systems administrator at a university lab copied a working remote server entry, added a line naming the GitHub server that ships with the app, and left the old address in place. Claude Desktop on the lab's third-party (3P) deployment rejected the entry.

The leftover field is the cause. In `managedMcpServers`, an entry for a built-in server (an MCP server bundled inside Claude Desktop on 3P) names that server in a `server` field:

```json
"server": "github"
```

That field takes the place of the `url`, `transport`, or `command` fields, which belong to remote and stdio entries. An entry that combines `server` with any remote or stdio field is rejected. The administrator fixes it by deleting the copied `url`, along with any `transport` or `command` line, and keeping `server`.